**Q: I'm about to run the baseline from anthropics/single-agent-loop-kit for the first time. When it reports back, will I only get a pass rate, or is there more detail?**

You get more than a pass rate. After the unchanged system has been scored, the single agent loop kit's Baseline step checks in, and the Found part of that check-in reports the score, latency, model calls and tokens per task. It also sets the tokens the baseline run actually used against the estimate you were given before the run, so you can see how close that figure was. Failures are itemized as well: each failing task appears with its cause, taken from the trace and written in one line. The same part goes on to list what the eval does not cover.